# Skills and skill versions in the Anthropic Python SDK

The Anthropic Python SDK handles skills at two levels, both in the beta namespace: the skill itself under `client.beta.skills`, and the versions of a skill under `client.beta.skills.versions`.

## The skill level

Four methods are listed directly on `client.beta.skills`: create, retrieve, list and delete. A new skill comes from `client.beta.skills.create(**params)`, which sends POST /v1/skills. An existing one is fetched with `client.beta.skills.retrieve(skill_id)`, which sends GET /v1/skills/{skill_id}. Each of these two calls returns a `BetaSkill`. The collection is read with `client.beta.skills.list(**params)`, a GET /v1/skills request whose result is a `SyncPageCursor[BetaSkill]`. Removal goes through `client.beta.skills.delete(skill_id)`, which sends DELETE /v1/skills/{skill_id} and returns a `BetaDeletedSkill`.

## The version level

Every version path contains the ID of the parent skill. The two methods that work on the collection of versions take `skill_id` as their first argument, and the three that work on one version have the signature `(version, *, skill_id)`, which makes `skill_id` keyword-only.

| Method | Request | Returns |
|---|---|---|
| `create(skill_id, **params)` | POST /v1/skills/{skill_id}/versions | `BetaSkillVersion` |
| `list(skill_id, **params)` | GET /v1/skills/{skill_id}/versions | `SyncPageCursor[BetaSkillVersion]` |
| `retrieve(version, *, skill_id)` | GET /v1/skills/{skill_id}/versions/{version} | `BetaSkillVersion` |
| `delete(version, *, skill_id)` | DELETE /v1/skills/{skill_id}/versions/{version} | `BetaDeletedSkillVersion` |
| `download(version, *, skill_id)` | GET /v1/skills/{skill_id}/versions/{version}/content | `BinaryAPIResponse` |

In the example below, `client` is an SDK client, and `skill_id` and `version` are identifiers that the program already holds.

```python
skill = client.beta.skills.retrieve(skill_id)
versions = client.beta.skills.versions.list(skill_id)
content = client.beta.skills.versions.download(version, skill_id=skill_id)
```

The first call yields a `BetaSkill`, the second a `SyncPageCursor[BetaSkillVersion]` and the third a `BinaryAPIResponse`.